**Questions and answers: labels that data-consolidate passes downstream**

*What does the skill produce when a join fails?* The data-consolidate skill, part of Anthropic's Claude for Manufacturing plugin, assigns each row without a partner to one of eight mismatch classes. Each class gets its own counts and example rows, on the view that a mismatch usually conceals a real business problem.

*Which class usually needs no action?* Class 6, the genuine one-sided record. Examples include a part in the ERP that was never produced, a machine in the CMMS absent from production records, and a supplier without purchase orders in the window. The key is well-formed, no normalization matches it, and the absence is consistent with the record's type and dates. No fix is proposed, and the record is reported without alarm.

*When does a Class 6 record become an exception?* It becomes one when another source contradicts it. If a closed production work order has no MES output but appears on a nonconformance report (NCR), on inspection rows or in a lot, its parts were plainly made. The record keeps class 6 and carries `contradicted_by`, with a value such as `quality_ncrs.csv NCR-2026-0141`. Consumers route it as "one-sided, contradicted by NCR-2026-0141" and never to "Checked, nothing wrong". The evidence has to show the missing activity itself; downtime or maintenance on a machine with no production does not qualify.

*Which labels affect quoting?* A routing (the operation list for one revision of a part) written for a different revision is kept on the `routings` tab and marked `revision_mismatch`. The `quote-build` skill displays it as superseded and never prices from it. A routing lacking any revision is labeled revision-unknown rather than assumed current, and `quote-build` may rely on it only if every affected line carries that label.